# Pull request: finish first-time Sign in with Claude

**Summary.** This change takes a checked callback through to a session in our product. Sign in with Claude is a Beta Service, so expect endpoints and parameters to move.

**1. Token request.** We authenticate with a client assertion, a short-lived JWT from our identity provider. The JSON body sent to `https://auth.claude.com/v1/oauth/token` has `grant_type` (value `authorization_code`), `code`, `code_verifier`, `redirect_uri`, `client_id`, `client_assertion_type` and `client_assertion`. Reviewers, please note the risk: if this hand-written call replaces an authentication library's token request, that library might skip security checks.

**2. Response handling.** The test fixture is:

```json
{"access_token": "EXAMPLE_ACCESS_TOKEN", "token_type": "Bearer", "expires_in": 3600, "id_token": "EXAMPLE_ID_TOKEN", "scope": "openid email"}
```

We read `id_token` and validate it before using any claim. Sign-in has no use for `access_token`.

**3. Choosing the account.** When no account holds the token's `sub` claim, we search by email address to avoid a duplicate. That search depends on the `email` scope. The branches are:

| Address on an account? | `email_verified` | Action |
|---|---|---|
| No | Either | Present our privacy policy and terms, then create the account |
| Yes | `true` | Use that account with no login |
| Yes | Absent | Require one login to that account, even when the browser is already logged in to it |

In the last branch, a login to some other account results in no link. The claim has just two states, `true` and absent.

**4. Final steps.** We write `sub` to the created or matched account and then start our own session. An existing browser login alone never triggers that write.